Three failures reliably follow text copied from an old proposal into a new one: a leftover name of the wrong agency, a number that has gone out of date, and an answer aimed at last time's requirement instead of the current one. Reuse is still worthwhile, since experienced bidders reach volume this way and earlier wording has usually come through an evaluation already. Anthropic's grant-rfp-writer skill (Small Business plugin) balances the two by directing Claude to start from the closest prior response, adapt it without pasting, and check each reused paragraph against the present requirement.